The Claude Developer Platform is where teams can deploy security agents, according to Anthropic's cybersecurity solutions page. Through the Agent SDK, MCP and the Claude API, teams ship defender tools and custom security agents. Anthropic lists three protections as built in: sandboxed execution, credential isolation and audit logging.